**We build our own gateway software. I heard Anthropic is opening up the protocol behind the Claude apps gateway. Is that so?**

What you heard matches Anthropic's statement. In its June 29, 2026 announcement of the Claude apps gateway, Anthropic said it was also publishing the protocol that the gateway uses. The stated purpose is to let other gateway developers implement the same features. For reference, Anthropic's own gateway is a self-hosted control plane for Claude Code that handles five areas: identity, policy, telemetry, routing, and spend caps.